**Q: Any tool calls that escape their time limit in a Claude Managed Agents session with async tools?**

A: Only calls that run as MCP Tasks. Every other call keeps its time limit, exactly the constraint you might have hoped async tools would remove.

Async tools (beta, select models) change who waits, not how long a call is allowed to take. The agent writes a script, the script calls the tool and waits for the result, and the agent keeps working and answering messages in the meantime. The call underneath is still bound by its limit. When you plan long-running work for a built-in, MCP or custom tool, design it around the call's time limit unless that call runs as an MCP Task.